Three branch offices of a surveying firm buy cloud services separately, and one developer supports them all. He wrote a config check for a helper in which Claude clicks through a desktop mapping program, and the check stores a single true-or-false flag for each model.

One flag is too little for the computer use tool, Claude's screenshot, mouse and keyboard feature. Its status is "available" or "beta" on select models, and every platform has its own list, so the check needs the model and the platform together. Claude Opus 5.6 is available on Claude Platform on AWS but is not listed on Microsoft Foundry (hosted on Azure). Claude Sonnet 4.6 is beta on Amazon Bedrock (bedrock-runtime) and absent from Amazon Bedrock's list. He should key the table on the pair and record one of three outcomes: available, beta or not listed.